**Q: Where in the Foundry portal is the API key for Claude Desktop? I've clicked around for ten minutes and can't find it.**

It is on the Claude deployment itself. In the Microsoft Foundry portal:

1. Make sure the **New Foundry** toggle is on.
2. Go to **Build > Models**.
3. Open your Claude deployment.
4. Copy the **Key** from the **Details** tab.

Place that value in the managed configuration of Claude Desktop on 3P (third-party) as `inferenceFoundryApiKey`. This step applies only to the API-key approach for Microsoft Foundry, in which the key is a shared, long-lived secret that gives no per-user identity. In-app Entra ID sign-in uses an app registration instead.